**Canonical skill names in claude-for-legal**

The CLAUDE.md of `claude-for-legal` requires skill names in prose to be canonical. When a `SKILL.md`, especially `customize` or `cold-start-interview`, tells the user to run `/foo`, then `foo` must be the actual name of the `skills/<foo>/` directory. A short form such as `/triage` for `/use-case-triage` looks right on the page but is a dead command: the user types it and nothing happens. References to Claude Code built-ins (`/mcp`, `/plugin`) and to other plugins (`/<other-plugin>:<skill>`) are fine.